"Introduction to Claude Tag" is a Claude Academy course for knowledge workers who have recently gained access to Claude Tag in their channels. It teaches how to hand Claude work, how to check the results, and how to make it more useful for the team over time. Anyone responsible for setting Claude Tag up for others in their organization should start with the admin setup guide instead.